A property-inspection copilot keeps a long building code in the prompt cache and fetches photos through MCP tools. Its owner asks what survives when a declined turn moves to a backup model.

With server-side fallback, the beta Claude API feature (header `server-side-fallback-2026-07-01`) that retries safety-classifier refusals, three things don't make the trip:

- The first model's prompt cache isn't read, because a cache belongs to one model.
- Preserved thinking blocks that the fallback model can't read play no part in its answer.
- Images from MCP tools are left out once the fallback model takes over, and no error signals it.

Server tools, the MCP connector, and the advisor tool carry over, and the fallback model can call them. Compaction and context editing carry over as well, though a declined summary doesn't fall back.